**Near my usage limit, Claude Code's next-prompt hints vanished. Can I keep them?**

*I've got some quota left and I lean on those suggestions a lot, so losing them early is annoying.*

You can keep them a while longer. Claude Code skips prompt suggestions, the follow-up prompts it offers after Claude responds, when your account is close to its usage limit or has reached it. Setting the environment variable `CLAUDE_CODE_ENABLE_PROMPT_SUGGESTION` to `true` holds off this skip until you actually hit the limit:

```bash
export CLAUDE_CODE_ENABLE_PROMPT_SUGGESTION=true
```

Once the limit is reached, the skip applies even with the variable set. Keep in mind that each suggestion comes from a short background request to your session's model, and that request counts toward your plan's usage limits or your API costs.